**Two customer messages in a row**

In a knitting-pattern assistant, a customer asked for a sweater pattern, the turn stopped before any part was finished, and she moved on to a new question. The app's saved history now shows two `user` messages back to back, because the developer stored nothing for the abandoned reply.

The chat runs on a Claude API message thread with Resumable Messages enabled (beta, header `resumption-2026-10-08`), the feature that lets a paused turn continue from a token. For this combination, a turn that ends with no complete block and is never resumed still belongs in the application's own copy of the conversation. It is recorded as an `assistant` message with empty `content`, placed between the two customer messages.